**Q: I assumed connecting GitHub to Claude was a paid feature and probably limited to open-source repos. I'm on the Free plan and my code is private. Am I out of luck?**

No, both assumptions are wrong. Claude's GitHub integration, which lets Claude read repository code and answer questions about it, is offered on every plan, and that includes Free. It isn't restricted to open-source code either. Public repositories work, and so do private ones, on the condition that you grant access to them. For your private repository, you give that permission on the Claude GitHub App installation page on GitHub, where you can allow access to all of your repositories or just to the ones you pick.